Technicians at an appliance repair company ask a Claude assistant about dishwasher faults. The function behind it finds the service manual and a photo of the control board. Until now the developer has typed out descriptions of those photos, assuming a function could only send back plain text.

With the tool runner, the beta feature of Anthropic's SDKs that runs tools when Claude calls them, a tool's result can take two forms: a string, or content blocks. Content blocks may be text, image, or document blocks, which lets a tool return multimodal results. The lookup could return a text block with the fault code, an image block with the board photo, and a document block with the manual. Which form a tool returns depends on the tool signature in the SDK being used, so the developer checks that signature first. A plain string result becomes a single text content block.